**Reading the response after deliberately changing `system`**

An empty `input_transformations` array in a 200 response is inconclusive when you've edited the system prompt to invalidate a thinking block. It means nothing failed, so confirm the conversation contains thinking from the model being called. Entries of type `thinking_mismatch_allowed` in a 200 mean invalid blocks got through to Claude. A 400 error containing `bound to a different conversation` means rejection. These are the three results of testing the Claude API's prefix check on a model like Claude Opus 5.5, using the beta header `thinking-binding-controls-2026-08-01` without `prefix_mismatch_behavior`.